**Q: Am I right that Claude Data is what used to be called Dashboards? And can it use our data team's approved definitions?**

Right on both points, with one condition. Anthropic lists the artifact type as Claude Data, formerly Dashboards. It connects to tools like Snowflake and Salesforce, and it can use definitions that a company's data team certifies, although Anthropic marked that capability as beta. The output goes beyond what the old name suggests: Claude Data can create dashboards, visual data stories or narrated short videos. Anthropic announced it together with Claude Sheets and Claude Whiteboards.